**Q: Could someone share a curl command for creating an MCP tunnel on the Claude API? I'd like to try it from my terminal first.**

This request calls Create Tunnel, with your key in `ANTHROPIC_API_KEY`:

```bash
curl https://api.anthropic.com/v1/tunnels \
    -H 'Content-Type: application/json' \
    -H 'anthropic-version: 2026-10-21' \
    -H 'anthropic-beta: mcp-tunnels-2026-06-22' \
    -H "Authorization: Bearer $ANTHROPIC_API_KEY" \
    -d '{
          "display_name": "Internal MCP servers"
        }'
```

On success you get status 200 and the tunnel object, including its `id` and `domain`. The beta header is required because the Tunnels API is in research preview, and it may change without a deprecation period. Running the command twice creates two tunnels, and each rejects MCP traffic until a CA certificate is added.